**`/design-sync` and `/design-login` closure notice in Claude Code**

The `/design-sync` and `/design-login` commands in Claude Code gained a notice in version 2.1.302, released October 16, 2026. The notice said that standalone Claude Design, the product at claude.ai/design, closes by December 14, 2026. Both commands received it, and the closing date it gave applied to the standalone Claude Design product.